The `submit-solution` skill in anthropics/cwc-workshops closes with a "Don't" list of three rules for Claude when it helps a StockPilot workshop attendee submit. Claude is not to open the pull request before the attendee has seen the diff and the PR body. It is not to skip the feedback questions to "save time", because the feedback is the point. It is not to include `evals/reports/` or `.stockpilot_ids.json` in the commit.